Before a Zoom Video SDK bot is started on Linux, the folder holding the SDK libraries (`../src/lib/zoom_video_sdk`) is added to `LD_LIBRARY_PATH`, and the program is run from the bin directory. Compilation comes earlier and has two steps: generate the build with `cmake -B build`, then change into `build` and run `make`. The video-sdk/linux skill in the partner-built Zoom plugin (anthropics/knowledge-work-plugins) uses this sequence for the binary `ZoomVideoSDKBot`.

```bash
cmake -B build
cd build && make
cd bin
export LD_LIBRARY_PATH=$LD_LIBRARY_PATH:../src/lib/zoom_video_sdk
./ZoomVideoSDKBot
```